**Different models and settings for different teams**

Suppose one team should have a different set of models, different Claude Code settings, or a different model provider than another. Groups already defined in the identity provider (IdP) can drive all three, mapping to model allowlists, managed settings policies, and upstreams. The model limits are checked on the server, and the policy chosen for a group is applied by the Claude Code CLI at its managed settings tier. The self-hosted service that does the enforcing and choosing is Claude apps gateway.